**Transcription, live streaming and subsessions in the Zoom Video SDK for Web**

Live transcription runs on `startLiveTranscription()` and `stopLiveTranscription()`, with `enableReceivingCaption(enable)` for captions and `setSpokenLanguage(language)` for the language; they are reached via `client.getLiveTranscriptionClient()`. Streaming with a URL and key uses `startLiveStream(url, key)` and `stopLiveStream()` from `client.getLiveStreamClient()`. Subsessions are managed with `createSubsessions(names)`, `openSubsessions(rooms)`, `closeAllSubsessions()`, `broadcast(message)` and `getSubsessionList()`, which the Zoom plugin's navigation guide places behind `client.getSubsessionClient()`.

```js
const client = ZoomVideo.createClient(); // the VideoClient singleton
client.getLiveTranscriptionClient().setSpokenLanguage(language);
client.getLiveStreamClient().startLiveStream(url, key);
client.getSubsessionClient().broadcast(message);
```